**Worked examples in discover-brand's ranking reference**

The ranking reference for the discover-brand skill in Tribe AI's Brand Voice plugin for Claude Cowork shows its formula on two made-up examples under default weights. A recent brand guidelines document, classed AUTHORITATIVE (official brand documentation, trust weight 1.0), gets 1.0 for recency, explicitness and authority and 0.7 for specificity and consistency. A recent Gong sales-call transcript, classed CONVERSATIONAL (trust weight 0.6), gets 1.0, 0.2, 0.4, 0.7 and 0.4 on those five factors.

```
(1.0×0.30 + 1.0×0.25 + 1.0×0.20 + 0.7×0.15 + 0.7×0.10) × 1.0 = 0.925
(1.0×0.30 + 0.2×0.25 + 0.4×0.20 + 0.7×0.15 + 0.4×0.10) × 0.6 = 0.345
```